**Q: Build with WordPress site auditor: just a report of problems, correct?**

No, it goes further than reporting. The site auditor in Build with WordPress, a plugin in the Claude plugin marketplace on claude.com, checks a site in three areas: accessibility, design and performance. According to the plugin's listing, "It fixes what it finds, then re-checks until everything passes." The described behavior is a loop in which the auditor checks the site, applies fixes for the issues it found and runs the checks again, repeating until they all pass. One of the listing's suggested prompts matches this kind of work: "Check my site for accessibility and performance issues."